**Keeping finished work out of your digest**

Completed threads clutter a review queue when they look the same as those still waiting on you. In Slack with Claude Tag, you separate them in two steps: flag whatever you regard as finished, and instruct your digest routine to leave flagged threads out. The flag is an emoji reaction, ✅, and the convention is called marking closed threads.